**Q: I pointed the Claude Science desktop app at a custom storage folder a while back. To remove all its data, is deleting that one folder enough?**

No, there are two folders to delete. When **Settings > Storage > Data location** shows a non-default folder, that folder holds your current projects. The default folder (`~/.claude-science`, or `%USERPROFILE%\.claude-science` on Windows) still holds your environments and your sign-in, and it can hold projects from before you set the location.

The app has closed, so add your work to Claude at claude.ai/move-claude-science first. Next, move anything you stored yourself out of the **Data location** folder and delete that folder, then delete the default one. Files in folders you granted Claude access to aren't affected, unless they're inside the **Data location** folder.